A scientist on a drug discovery team has mapped new samples onto an annotated atlas. A colleague asks him for the cell type of each cell and some sign of how sure each call is.

Both come from the fine-tuned scANVI query model, as shown in `scarches_mapping.md`, the scArches reference in the scvi-tools skill of Anthropic's bio-research plugin. `query_scanvi.predict()` returns the predicted cell type labels. `query_scanvi.predict(soft=True)` returns prediction probabilities, and the row maximum, taken with `.max(axis=1)`, serves as a per-cell confidence score.

```python
predictions = query_scanvi.predict()
adata_query.obs["predicted_cell_type"] = predictions

soft_predictions = query_scanvi.predict(soft=True)
adata_query.obs["prediction_confidence"] = soft_predictions.max(axis=1)

adata_query.obsm["X_scANVI"] = query_scanvi.get_latent_representation()
```

The labels go into `obs["predicted_cell_type"]` and the scores into `obs["prediction_confidence"]`. The latent representation, the cells' embedding, is stored in `obsm["X_scANVI"]`, from which the workflow computes neighbors and a UMAP.